An online language school has run its lesson-planning server through an MCP tunnel in Claude Enterprise for a while, and the setup token was revoked right after installation. Now outbound traffic is moving behind a proxy that decrypts TLS. The developer reasons that, with no live token, the install counts as token-free and `tunnel-gateway` can stay unchanged.

That reasoning misses where the install's certificate authority (CA) came from. When the setup component created the CA for a running install, pick images as though the setup token were still in use. Running setup again later can fail if the forward proxy's CA is absent, and `tunnel-gateway` is the image that runs the setup component.

For this school, that means adding the forward proxy's CA to `tunnel-gateway` if the tunnel client is exempt from inspection, or to both `tunnel-gateway` and `tunnel-client` if all connections are inspected.